A new Privacy Impact Assessment (PIA) should look like the ones a team already produces, not like a generic document. That goal is why Claude is told to follow the seed PIA's structure whenever it has been captured in the config CLAUDE.md; the seed PIA is the example the team provided at setup. Teams also differ on when they assess: one may PIA everything, another only high-risk processing, so the house trigger can diverge from regulatory DPIA triggers. Both points come from pia-generation, a skill in the privacy-legal plugin of Anthropic's claude-for-legal repository.